**Which constructor argument switches on logs for the Anthropic Python client? I can't find one.**

Look in the environment instead: the switch is a variable named `ANTHROPIC_LOG`. Setting it to `debug` or to `info` enables logging in the `anthropic` SDK. For a script called `app.py`:

```bash
ANTHROPIC_LOG=debug python app.py
```

Swap in `ANTHROPIC_LOG=info` for the other level. The SDK emits its logs through `logging`, the module in Python's standard library, so there is no separate logging package to install, and the code that builds your `anthropic.Anthropic()` client can stay as it is.